A channel in Claude Duet is a separate thread with the same memory. Claude Duet is a proactive agent whose work on a user's goals can be followed from one main thread. When a single topic starts to fill that main thread, the user can start a channel for the topic and continue it there, while the memory stays shared with the main thread.